Customers who apply one task to every contract or invoice need results that hold from run to run. According to Yashodha Bhavnani, "Inconsistency doesn't just cost you the bad deliverable; it costs you the ability to trust the good ones." Bhavnani is VP of AI Products at Box, and for this reason Box checks consistency over repeated runs when it evaluates models. Alongside grading the deliverable, Box logs each run's tokens, cost, tools called and time to finish.